**The `Stopped watching` line in Claude Code**

`Stopped watching` begins the line to look for after a watch ends. A watch is Claude's ongoing work on your pull request, which starts after `/ship`'s review or when you type `/steward`. The line gives the reason after the word "because". It may also give a command, and typing that command starts the watch again. For a check on whether a watch is still running, type `/tasks` in a terminal session while Claude is idle.